Before his company builds on the Model Context Protocol (MCP), a CTO asks what happens if the project's founders step away. MCP has a succession rule for Lead Maintainers, the founding role. Succession begins when the departing Lead Maintainer gives written notice. If that person cannot give notice, it begins when the remaining Lead Maintainers or the Core Maintainers determine that the person is unable to continue serving.

What follows depends on who is left. If at least one Lead Maintainer remains, those remaining appoint the successor, by majority vote when there is more than one, and they keep governing in the meantime. If none remain, the Core Maintainers appoint a successor by majority vote within 30 days, and the project operates by two-thirds vote of Core Maintainers until the new Lead Maintainer is appointed.